OneNote access through the local Microsoft 365 connector for Claude Desktop has three limits. First, OneNote has no search over page text, so Claude finds a page by its notebook, section, title, and date. Second, OneNote isn't available where the `azureCloud` setting is `us-gov-high` or `us-gov-dod`. Third, when the connector's `managedMcpServers` entry has a `sensitivityLabels` list, used to block content by sensitivity label, the connector refuses every OneNote page.